A developer runs an interactive fiction game where a lengthy description of the world and its characters opens every request. Sessions last for hours and the story so far gets condensed several times. The goal is to keep the world description cached through all of those condensations.

On the Claude Messages API, the condensing is threshold compaction, a beta feature (header `compact-2026-01-12`) that summarizes older context when input tokens reach a trigger. To get the most prompt cache hits alongside it, put `"cache_control": {"type": "ephemeral"}` at the end of the system prompt.

That breakpoint caches the system prompt apart from the conversation. Each time compaction happens, the system prompt's entry remains valid and is read from cache, and the only new entry to write is the summary. The world description therefore stays cached across multiple compaction events in one session.